**Keeping an unattended TypeScript agent retrying through a long outage**

An unattended TypeScript Agent SDK job may need to outlast an outage longer than the usual retry limit covers; `CLAUDE_CODE_MAX_RETRIES` defaults to `10` and is capped at `15`. Claude Code can instead go on retrying transient capacity errors. From v2.1.199 the same switch also removes the cap of `15` and makes `300` the default retry count for other transient errors. The switch is `CLAUDE_CODE_RETRY_WATCHDOG`, set to `1` in the `env` option of `query()`.

```typescript
options: {
  env: { ...process.env, CLAUDE_CODE_RETRY_WATCHDOG: "1" },
}
```